A bike-share operator's engineer has tested the new containers that link Claude to the fleet tools, and every call succeeded. Two sets are still running, and she wants the old one gone and ordinary commands pointing at the new one.

The last step of the no-gap method for a Claude Enterprise MCP tunnel on a single Docker Compose host does both. In the shell where `OLD` and `NEW` hold the two Compose project names, she runs:

```bash
docker compose -p "${OLD:?}" stop tunnel-client && docker compose -p "${OLD:?}" down &&
  sed -i."${NEW:?}" '/^COMPOSE_PROJECT_NAME=/d' .env && rm ".env.$NEW" &&
  printf '\nCOMPOSE_PROJECT_NAME=%s\n' "$NEW" >> .env && unset OLD NEW
```

The command stops the first project's tunnel client, removes that project, and records the new project's name in `.env` as `COMPOSE_PROJECT_NAME`. It then clears both variables. Afterward, `docker compose ps` lists the new project's containers.